**Naming a Claude Code plugin**

*I called mine "Deploy Helper" so it looks nice in lists, and figured I can rename it whenever. Any problem with that?*

There are two. First, a Claude Code plugin should have a kebab-case name, meaning lowercase words joined by hyphens, such as `deploy-helper`. The `claude plugin validate` command warns on other forms.

Second, renaming isn't something to count on. Treat the name as permanent, because users install, enable, and configure your plugin by `name@marketplace`, where the second part is the marketplace that lists it.

You can still have the friendly label. Set `displayName` in `plugin.json` for the text users see, so the plugin is named `deploy-helper` while its `displayName` reads "Deploy Helper". Settle on the name before your first release.